The `anthropic-beta: ce-plugins-2026-09-01` header is accepted by Validate Plugin Marketplace Archive, the Plugins API endpoint with which Claude Enterprise organizations check a zipped plugin marketplace, but the endpoint does not require it. A request that leaves the beta header out must send `anthropic-version`, as this one does:

```bash
curl https://api.anthropic.com/v1/organizations/plugin_marketplaces/validate_archive \
    -H 'Content-Type: multipart/form-data' \
    -H 'anthropic-version: 2026-10-21' \
    -H "Authorization: Bearer $ANTHROPIC_API_KEY" \
    -F 'archive=@/path/to/archive'
```